An agent definition written for the Claude API with the following block can't be reused unchanged on Amazon Bedrock:

```json
{
  "multiagent": { "type": "multiagent_20261001" }
}
```

Claude Managed Agents (beta) on Bedrock lacks the `multiagent_20261001` type, and it also lacks advisor models, the models an agent consults for guidance while doing the work itself. For multiagent orchestration on Bedrock, the `multiagent` block takes a single type: `coordinator`.